Hobbyists run a 3D-printing helper on the workshop computer, where the developer's own Python REPL tool talks to the printer. The developer also lets Claude do geometry calculations in Anthropic's cloud sandbox, and expects a mesh file saved there to turn up in the printer's folder. It never does.

Two separate computers are involved. The Claude API's code execution tool runs in Anthropic's sandboxed container, which has no internet access and is isolated from the host system. A client-provided tool that runs code, such as a Bash tool or custom REPL, runs in an environment that the developer controls. Variables, files and state don't persist from one to the other.

To move a result across, its output has to be included explicitly in a later tool call. The system prompt should describe this split, directing local printer work to the client tool and general computation to `code_execution`.